A person who wants the Claude app's sidebar out of the way can close it, but turning it off entirely is not currently possible. The available control is a toggle that closes the sidebar and opens it again. That control is the button located at the sidebar's top left.